Back from two weeks at a trade fair, Olumide, a sales engineer, finds a to-do list full of items that nobody has touched. He suspects his assistant's picture of his projects has holes too.

The `/update` command in the productivity plugin, which Anthropic publishes in its knowledge-work-plugins repository, deals with both. He types:

```
/update
```

The command does three things. It triages stale items in the task list, which the plugin keeps in `TASKS.md`. It checks the plugin's workplace memory of people, projects and terminology for gaps. It also syncs from external tools if applicable. The README says that without connected communication and project management tools, tasks and memory are managed manually. A deep scan of email, calendar and chat is a separate variant, `/update --comprehensive`.